**Decision guide: what the pia-generation skill checks, and who decides**

The pia-generation skill in the privacy-legal plugin of Anthropic's claude-for-legal repository branches at several points while producing a Privacy Impact Assessment (PIA). Most of the answers sit in `~/.claude/plugins/config/claude-for-legal/privacy-legal/CLAUDE.md`.

**Was a seed PIA structure captured?** The seed PIA is the team's own model assessment. If its structure is in the config file, Claude is told to use it. If not, the skill's default template is the fallback.

**Which header goes on top?** The work-product header comes from the file's `## Outputs` section and varies with the user's role.

**Who rates overall risk?** In the default template, the reviewer does, choosing Low, Medium, High or Very high. The rating sits under a two-sentence executive summary that says what the feature is and whether it is okay.

**Is the document staying internal?** If so, the skill regards it as research and documentation. If a data protection impact assessment (DPIA) is being submitted to a supervisory authority, or voluntarily disclosed to a regulator in response to an inquiry, that is the consequential act. The document enters the supervisory record, where a material omission or error becomes enforcement exposure.

**Is the person submitting a lawyer?** Claude reads `## Who's using this` before any DPIA or equivalent assessment goes to a regulator. A Non-lawyer is asked whether an attorney has reviewed it, and nothing proceeds without an explicit yes.

**What if there was no attorney review?** The user gets a 1-page brief to bring to one. It states the regime and regulator, whether the submission is mandatory or voluntary, the risks, the residual risk, any flagged uncertainty, and three things to ask before filing. The skill also names referral services, such as a US state bar or the SRA/Bar Standards Board in England & Wales.